Jonas has just taken over as administrator for a software company's Claude organization, and his predecessor's handover notes do not say which arrangements with Anthropic are in place. For Access Transparency, he can read the answer from Anthropic's Compliance API. A call to `GET /v1/compliance/organizations/{organization_id}/settings` returns the organization's effective settings, and the `settings` array contains a boolean entry named `access_transparency_enabled`:

```json
{
  "name": "access_transparency_enabled",
  "value": true,
  "type": "boolean"
}
```

The endpoint normally leaves out settings that administrators cannot change, but settings that report a compliance arrangement with Anthropic are an exception, and the Access Transparency setting is always included. Its value tells Jonas whether the arrangement is in place at the organization level.